Claude Fable 5's system prompt for claude.ai and the Claude apps is public. Anthropic posts it among the Claude Platform release notes, in the part devoted to system prompts, at https://platform.claude.com/docs/en/release-notes/system-prompts/overview, and the anchor `#claude-fable-5` on that address leads to the entry for this model. The entry shows the prompt that Claude Fable 5, a legacy model released June 9, 2026, uses in those two places: the claude.ai website and the Claude apps.